The two founders of an invoicing startup have tested their Claude integration and sent it in for listing. One of them considers the project finished. The other wonders whether companies like theirs usually release anything alongside the server.

Anthropic's `build-mcp-server` skill, the entry point of the `mcp-server-dev` plugin for building Model Context Protocol (MCP) servers, addresses that question in the last step of its testing and publishing phase. It tells Claude to recommend that the developer also ship a plugin that wraps the MCP server with skills. The reason given is what others do: "most partners ship both."

This is phrased as a recommendation, and it follows the step of submitting to the Anthropic Directory. The skill sends founders like these to https://claude.com/docs/connectors/building/what-to-build for more.